# Code review: a Claude Code plugin manifest with hooks, MCP and LSP entries

The change under review edits `.claude-plugin/plugin.json`, the manifest of a Claude Code plugin:

```json
{
  "name": "deploy-tools",
  "hooks": [
    "./config/extra-hooks.json",
    {
      "PostToolUse": [
        {
          "matcher": "Write|Edit",
          "hooks": [
            { "type": "command", "command": "\"${CLAUDE_PLUGIN_ROOT}\"/scripts/format.sh" }
          ]
        }
      ]
    }
  ],
  "mcpServers": "./bundle.zip",
  "lspServers": {
    "go": {
      "command": "gopls serve",
      "transport": "socket",
      "extensions": { "go": "go" }
    }
  }
}
```

It also adds `config/extra-hooks.json`, whose outermost structure is `{ "PreToolUse": [ ... ] }`.

**The `hooks` array is correct.** One array can name a hooks file and declare an inline hook, and the inline object rightly starts at the event name with no wrapper.

**The hooks file will not load.** A referenced file needs the shape of `hooks/hooks.json`, with a top-level `"hooks"` key. Change it to `{ "hooks": { "PreToolUse": [ ... ] } }`.

**`./bundle.zip` fails validation.** An MCP bundle path or URL must end in `.mcpb` or `.dxt`. Given `"./bundle.mcpb"`, Claude Code extracts the bundle into `mcpb/` under the plugins root and reads its server config. A bundle URL is handled the same way after a download.

**`command` contains a space.** That is allowed only when the value starts with `/`. Use `"gopls"` and move `serve` into `args`.

**`extensions` is not a field.** Language server configs are strict, so an unknown key fails validation. The required field is `extensionToLanguage`, which needs at least one entry, with keys that start with a dot.

**`transport` is valid but misleading here.** Claude Code accepts `socket`, yet it runs every language server over stdio, and the stdout protocol rules still apply. Drop the line, since `stdio` is the default.

The corrected server entry:

```json
"go": { "command": "gopls", "args": ["serve"], "extensionToLanguage": { ".go": "go" } }
```